**Q: What did Shahboz Ibragimov mean by "Give Claude more room, sooner"?**

He meant that he had been too cautious with work he could trust his agents to do. Ibragimov, a business development representative on Anthropic's Japan team, listed the lesson in his October 16, 2026 post about his fleet on Claude Managed Agents (beta). At first he kept doing tasks that he assumed needed him: updating the shared knowledge base and editing each agent's instructions by hand. Both worked fine once he let go of them. By the time he wrote, the agents put what they learned into the knowledge base themselves, and the coordinator, the fleet's operations-manager agent, updated the other agents' instructions when he asked in plain English.